Wen's old Claude workflow lists the turn limit and the model as two separate keys under `with:`. She is moving it off `anthropics/claude-code-action@beta` and plans to copy those keys over unchanged.

The upgrade to v1 handles them differently. In v1 of the Claude Code GitHub Action, which runs Claude Code in GitHub workflows, CLI options such as `max_turns` and `model` move into `claude_args`, the input that accepts any Claude Code CLI argument. Wen removes the two keys and writes them as flags:

```yaml
- uses: anthropics/claude-code-action@v1
  with:
    claude_args: "--max-turns 5 --model claude-sonnet-5"
```

`--max-turns` limits the number of conversation turns, and `--model` picks the model. The same upgrade also calls for removing `mode` and replacing `direct_prompt` with `prompt`.